**Least privilege for Claude Tag's federated identity**

Two limits apply when IAM roles go directly to the federated identity of a Claude Tag Google Cloud connection. One concerns size: keep the grants to what Claude actually needs. The other concerns the recipient: a role may name an individual agent or the organization's agents as a group, but never the whole workload identity pool. The member to leave without any grant is the one ending in an asterisk after the pool ID, known as the pool-wide principal set, for example `principalSet://…/workloadIdentityPools/claude/*`.